A spreadsheet-minded analyst wants to rebuild a repricing by hand to check it. The swap in front of him paid out several incoming amounts, and he needs the exact formula that assigned each its new value.

For swaps with many inflows (assets received), whether there is one outflow (asset surrendered) or many, `tres-asc845-swap-reprice-skill` in the TRES Finance plugin for Claude Code works like this:

```
totalOutflowFiat = sum(outflow.fiatValue for each outflow)
totalInflowFiat = sum(inflow.fiatValue for each inflow)
difference = totalOutflowFiat - totalInflowFiat
totalInflowTokens = sum(inflow.amount for each inflow)
for each inflow:
    tokenProportion = inflow.amount / totalInflowTokens
    inflow.newFiatValue = inflow.fiatValue + (difference * tokenProportion)
```

With a single outflow, the outflow total is simply that leg's `fiatValue`. Each inflow keeps its existing value and adds its token-weighted share of the difference. A 35-token inflow worth $35, out of 85 inflow tokens with a $15 difference, becomes $35 + $6.18 = $41.18.